`client.beta.environments.work.stats` is the Python and TypeScript method for WorkQueueStats, an operation in Claude Managed Agents (beta) that applies to self-hosted environments (`type: "self_hosted"`). It reports three things about the environment's work queue: depth, pending items and workers. Authentication for this endpoint is by `x-api-key`.

```http
GET /v1/environments/{environment_id}/work/stats
anthropic-version: 2026-10-21
anthropic-beta: managed-agents-2026-04-01
x-api-key: <key>
```